Callers of Anthropic's Rust SDK tell the variants of a union apart with `match`. The hand-written code offers no `as_x()` or `is_x()` for that, and it prefers the standard `From`, `TryFrom` or `Into` to a custom name, since it avoids helpers for what Rust can already say. Setters are placed on a variant's struct instead of the enum, and any state visible to callers is expressed as a type or an enum instead of a private flag. The anthropic-sdk-rust `CLAUDE.md` states the principle behind those last two choices as "What cannot be right does not compile."